**Reuse or create: the first sandbox question for a new agent**

A developer finishes configuring a PDF-summarizing agent in Claude Managed Agents and now needs somewhere for its tools to run. An earlier agent that reviews code already has a sandbox definition. If that definition's networking and type suit the new job, it can be used again, because nothing binds it to the earlier agent. The shared, reusable object is the environment, and looking through existing ones comes before making another.